Before quoting a job, a freelancer asks a bike-rental client one thing: who manages your Claude offering on Google Cloud? The client's booking assistant caches a long system prompt, and the job is to write a retry that sends refused requests to another model cheaply.

The tool for that is fallback credit, in beta on the Messages API, where a refusal supplies a token and the retry that sends it pays the read price for what the first model read from cache. The client's answer sets the valid beta headers. Claude Models on Google Cloud (Anthropic managed) has the Claude API's four: `fallback-credit-2026-07-01`, `server-side-fallback-2026-07-01`, `fallback-credit-2026-06-01` or `server-side-fallback-2026-06-01`. Claude Models on Google Cloud (Google managed) has the same two as Amazon Bedrock: `fallback-credit-2026-07-01` or `fallback-credit-2026-06-01`.

On the Google managed offering, the token is also bound to the caller identity, since there are no workspaces.